A litigation support specialist must tell employees to preserve documents for a case. One manager already objects that the scope is too wide, and a similar notice went out earlier on a related matter.

For such discovery (litigation) holds, the legal-response skill in Anthropic's Legal Productivity Plugin lists escalation triggers, which are conditions under which Claude should not generate a templated notice:

- potential criminal liability
- a preservation scope that is unclear, disputed or potentially overbroad
- questions about whether certain data is within scope
- prior holds for the same or a related matter
- a hold that may significantly affect ongoing business operations
- a conflict with regulatory deletion requirements
- a custodian (a person who needs to preserve material) who objects to the hold scope

The objecting manager and the prior hold both match. On `/legal-response hold`, the skill directs Claude to stop and alert the specialist.